**A short summary is not a bill**

An agent's log may show a one-sentence thought like "The lead time is 4 weeks, so there's a gap of about 1 week." That text is a summary, which the Claude API returns when `display` is `"summarized"`, and it doesn't reveal the cost of the thinking. To get real numbers, start two counters at zero when the user asks a question and add to them after every request until the turn finishes. One counter tracks output tokens and the other tracks thinking tokens, both read from the response's `usage`.